**A scripted run waits on a slow tool**

Paolo, a build engineer, sees Claude Code keep working during slow tool calls in his terminal. In his nightly `claude -p` script, the same call holds everything up.

In the main conversation, Claude Code moves an MCP (Model Context Protocol) tool call to a background task after two minutes, but these calls are excluded:

- Calls from subagents, except an MCP task (a long job the server runs itself) in the cloud
- Calls to IDE servers
- Calls in non-interactive mode, unless `CLAUDE_AUTO_BACKGROUND_TASKS` is set to `1`
- Calls with an open elicitation dialog, which asks the user for input, until the user closes it

The `-p` flag runs non-interactive mode, so Paolo's script falls under the third case. Setting `CLAUDE_AUTO_BACKGROUND_TASKS` to `1` lets those calls move to the background.